A few lines of frontmatter and a body of instructions are enough for the simplest verification skill in Claude Code, so a developer can write one by hand. In Delba de Oliveira's July 22, 2026 example, the frontmatter is:

```
---
name: verify-log-hygiene
description: Check that error logs include the request ID and never
  include the request body. Use when the diff touches error handling
  or logging.
allowed-tools: [Read, Edit, Grep]
---
```

The instructions follow below it in the same markdown file. That file is dropped into .claude/skills/ inside the project, here at .claude/skills/verify-log-hygiene/SKILL.md.